A consulting team signs in to Claude inside Excel and PowerPoint with Claude accounts. They want two more things: to let Claude call their outside tools, and to use it on tasks that span more than one Office program. Their administrator, Deepak, has so far opened only the baseline domains.

In the Claude for M365 add-in, these needs match MCP (Model Context Protocol) connectors and work across apps. In an Anthropic API (1P) deployment, where inference goes to `api.anthropic.com`, each one needs its own domain. Deepak allows `mcp-proxy.anthropic.com` for MCP connectors, because it is the proxy for connector tool calls. He allows `bridge.claudeusercontent.com` for work across apps, because it is that feature's WebSocket bridge. Each domain is conditional: it is required only if the organization uses the matching feature.